Some agents built with the Claude Agent SDK should work autonomously and yet keep safety guardrails on how they use tools. The SDK offers a mode in which a model classifier does the reviewing: it looks at actions like network requests and shell commands, and decides to allow or block every one it examines. That permission mode is named `"auto"`, and it is one of the values accepted by `permission_mode` in Python and `permissionMode` in TypeScript.